**When my team gets Safety Correspondence in Enterprise Frontier Safeguards, the prompt and the response come bundled inside it, right?**

They don't. Safety Correspondence in Enterprise Frontier Safeguards (EFS, in beta) never contains prompts and responses. The category has three parts: Safety Cases, Safety Notices, and your Safety Case Responses. Your team is the one that reviews Safety Cases. Prompts and responses belong to the two other categories that can go into a bucket in your own cloud account: Transcripts, which are readable copies for your team, and Sealed Safety Data, which is encrypted in Anthropic's format and also includes model reasoning.